Spend accounting for a Claude eval run covers all attempts, including retries and attempts that ended in failure. A call that was billed cost money whether or not it produced a scored result. To support the total, the runner copies the attempt's `model` and `usage` onto its error row whenever the call itself completed, and that usage is added to the spend along with the usage from successful cases.